**Code review question: `client.beta.files.list` but plain `client.files.download`. Typo?** A teammate wrote this to collect Claude Managed Agents outputs with the Python SDK, and the mismatch looks wrong.

It's the intended pattern. Managed Agents is in beta, and filtering files by `scope_id` requires the `managed-agents-2026-04-01` header, so the list call goes through the `beta` namespace. The download is made outside it, on `client.files`. Here `client` is an `Anthropic()` instance and `session` is the session that produced the files:

```python
files = client.beta.files.list(scope_id=session.id, betas=["managed-agents-2026-04-01"])
for file in files:
    print(file.id, file.filename)

if files.data:
    content = client.files.download(files.data[0].id)
    content.write_to_file("/tmp/output.txt")
```

The loop prints each file's ID and name. The `if files.data` check skips the download when nothing is listed, which can happen for a few seconds after the session goes idle.